**Quick check: can a single Claude Managed Agents session mix Opus and Sonnet?**

It can. In a multiagent session of Claude Managed Agents (beta), each agent has its own `model`, set when you create that agent, and its thread runs on that model. A code-review team can put the lead, which plans the change and integrates reports, on `claude-opus-5-6`. Narrower specialists such as a concurrency reviewer and a test writer can run on `claude-sonnet-5-6`. In the Python SDK, with prompts, tools and the roster left out:

```python
reviewer = client.beta.agents.create(name="Concurrency reviewer", model="claude-sonnet-5-6")
test_writer = client.beta.agents.create(name="Test writer", model="claude-sonnet-5-6")
lead = client.beta.agents.create(name="Engineering lead", model="claude-opus-5-6")
```

The lead also needs a `multiagent` argument that lists `reviewer.id` and `test_writer.id` in `predefined_agents`. Your client still creates one session and reads one stream.